**"Your own server certificate": six steps, or four with an active CA**

On Docker Compose, this Claude Enterprise MCP tunnel option runs in a fixed order:

1. Create the certificate authority (CA).
2. Issue the server certificate.
3. Add the CA to the tunnel with an Owner.
4. Check the certificate, and continue only if it passes.
5. Delete the `setup` service from `docker-compose.yaml`.
6. Copy the files into `data/` from the deployment directory.

```bash
sudo install -m 0600 -o 65532 -g 65532 /path/to/tls.crt /path/to/tls.key data/
```

Skip steps 1 and 3 when a CA made for this option is already active. Use its `ca.crt`, since a new CA occupies one of the tunnel's two places.